**Which create and delete tools does the Millentic connector expose?**

The Millentic connector for Claude lists creation tools that include these eight:

```
create_agent
create_automation
create_dashboard
create_form
create_interface
create_model
create_report
create_workspace
```

Its deletion tools include these seven:

```
delete_agent
delete_automation
delete_dashboard
delete_form
delete_interface
delete_model
delete_report
```

The names pair up for seven resource types: agents, automations, dashboards, forms, interfaces, models and reports each appear with both a create tool and a delete tool. Workspaces appear among the creation tools through `create_workspace`. An Interface, in Millentic's terms, is an internal app that Claude builds from a user's description.